Counsel sign-off should come before a chronology is distributed, because whether privilege is waived turns on the specific facts. A timeline that contains material taken from a privileged document can put privilege at risk once it is shared, and the outcome depends on the recipient and the governing doctrine, with common-interest, joint-defense, Kovel and work-product protections possibly applying. That caution is stated in the privilege gate of the `/chronology` skill, part of the litigation-legal plugin in Anthropic's claude-for-legal GitHub repository.